**Worked example: an agent handles a support escalation**

To show what an AI agent could do, Anthropic's guide "Building Effective AI Agents" uses the case of customer support escalations. The case is offered as an illustration of what is possible, not as a report on a named company. The agent could take these actions:

1. It reads the customer's issue.
2. It checks the account history.
3. It consults knowledge bases.
4. It drafts a personalized response.
5. It loops in specialists.

All of this, in the guide's account, could happen without human intervention.

The guide also says what gives systems like this their power. It points to a capacity for autonomous reasoning and tool selection, meaning that the agent works out what to do and chooses which connected tool to use. It pairs that capacity with two further traits: recovering from errors, and staying persistent until the goal is complete.

A deployed counterpart appears in the same guide. Gradient Labs, which builds customer operations agents for financial services, put into service a customer support agent made with Claude. That agent understands customer queries in their context and carries out standard operating procedures. According to the guide, the Gradient Labs agents achieved resolution rates of 80-90% and could take on complex workloads with limited human intervention. Employees were thereby freed for relationship building and other strategic work.